# Decision guide: what did this `tasks/get` response mean?

Clients of the Model Context Protocol (MCP) Tasks Extension poll `tasks/get` to learn how a task, an asynchronous `tools/call`, turned out. These questions follow SEP-2663 (Final, created 2026-04-27), whose text excludes protocol changes made after finalization.

**Is there a top-level error with code `-32602`?** The task could not be retrieved. The SEP's sample messages are "Failed to retrieve task: Task not found" and "Failed to retrieve task: Task has expired". Treat either as possible for an old task, since indefinite retention is not required and reporting a purged, expired task as not found is compliant.

**Is the status `failed`?** The underlying request met a JSON-RPC protocol error while executing. Read `error`, which MUST be present and hold that error. Read `statusMessage` if it exists, since servers SHOULD supply it for diagnostics. In the SEP's example, these fields appear within the response's `result` object:

```json
"status": "failed",
"statusMessage": "Tool execution failed: API rate limit exceeded",
"error": { "code": -32603, "message": "API rate limit exceeded" }
```

**Is the status `completed`?** Check `isError` before assuming that the tool succeeded. A call that works at the protocol level but returns a tool-level error looks like this:

```json
"status": "completed",
"result": {
  "content": [{ "type": "text", "text": "Failed to process request: invalid input" }],
  "isError": true
}
```

Servers MUST NOT use `failed` for such non-JSON-RPC errors, and they MUST report them as `completed` with details in `result`. A client can therefore read `failed` as a protocol-level fault only.